Mei builds an agent host for a design studio. One asset-library server lists two login services, and her code stores one client ID and one token per MCP server. After she switches from the first login service to the second, her saved credentials are refused.

The Model Context Protocol (MCP) specification 2026-07-28 explains why she could not count on them. When an MCP server's Protected Resource Metadata lists several entries in `authorization_servers`, each entry is an independent OAuth 2.0 authorization server. Consistent with RFC 6749 Section 2.2, a client identifier is unique to the authorization server that issued it.

MCP clients MUST keep separate registration state, meaning client credentials and tokens, for each authorization server. They MUST NOT assume that credentials valid for one will be accepted by another. Mei should store that state per authorization server and use only the credentials that belong to the one she selected.